**Prompt review: a thin request for a tech workforce toolkit**

A program manager drafted this message for Claude and planned to forward the first result to partners:

```
Create a program design toolkit in Excel for our training program.
```

**Comment 1: name the real model.** "Training program" is too generic for a tech workforce effort. Spell out what happens, for example 20-week virtual instruction + paid corporate internships + industry certifications. Include commitments from employer partners, the wraparound services on offer and outcome targets that are realistic. With those specifics, Claude's frameworks rest on implementation reality instead of abstract concepts.

**Comment 2: change a setting before sending.** A toolkit is a workbook of connected planning sheets, so planning matters. Picking a higher effort level in Claude's model menu helps it develop a more sophisticated framework: it works out the structure, weighs implementation challenges and tests logic connections ahead of building.

**Comment 3: do not treat the first draft as final.** Review the file and send targeted feedback, since each round improves the result. Useful requests include "Tighten the resource budget categories," "Make the logic model more visual with icons," and "Create dropdown filters on the evaluation framework."

**Comment 4: outside readers can get their own materials.** As a follow-up, ask Claude to use the toolkit to create external-facing pieces. One option is a single-page overview for potential participants covering offerings, eligibility, benefits and how to apply. Another is an FAQ document aimed at participants, employers and funders.